**Terminal value is 78% of enterprise value in my DCF. Is it true the initiating-coverage skill would flag that?**

Yes, 78% is over the line. Terminal value is the part of a discounted cash flow (DCF) valuation that covers the period after the explicit projections. The terminal value sanity check in Task 3 of the initiating-coverage skill, in anthropics/financial-services, asks whether it is below 60-70% of total enterprise value. When the share exceeds 70%, the skill's stated concern is that "projections may not be long enough." The separate DCF quality checklist in Task 3 sets the same upper bound, treating terminal value as reasonable when it is under 70% of total enterprise value.